**Async tools in Claude Managed Agents: where tool calls come from**

Async tools are a Claude Managed Agents session setting, chosen at creation with `async_tools={"type": "enabled"}`, that lets the agent keep working and answer messages while its tool calls run. In such a session the agent writes scripts that call its tools, and Anthropic's servers execute those scripts. The scripts themselves never appear as events. Each tool call that runs does produce its usual events, such as `agent.custom_tool_use` for a custom tool.